# Code review: hotfix for preserved-thinking 400s in a Claude API harness

**What the pull request does:** It rewrites the harness to be append-only, ships a reworded `system` prompt to all conversations, and catches the preserved-thinking 400 by retrying once with thinking blocks removed in memory. That 400 comes from the prefix check, which verifies that the content before a replayed `thinking` block has not changed.

**Comment 1: the fix is itself an edit.** Conversations already underway have thinking that was produced under the previous `system`. Pushing new wording into them changes their prefix, and the same goes for any change to `tools`. The append-only goal of the release does not exempt it. Please use the new version only for new conversations.

**Comment 2: the retry forgets what it removed.** The strip happens on a temporary copy and nothing is saved. On the following turn the harness loads the stored history, sends the refused blocks again, and gets another failure. This repeats on every turn until the conversation ends. Make the strip deterministic and record it so that later requests omit the same blocks.

**Comment 3: `prefix_mismatch_behavior` is not set.** Its default varies with the model and the surface. Left unset, a mismatch may only be recorded as `thinking_mismatch_allowed`, while a later request gets a 400. Choose a value explicitly for production, and monitor the `input_transformations` entries or the 400s. Those entries require the beta `thinking-binding-controls-2026-08-01`.

**Comment 4: staging results.** The description says staging ran with edited histories and saw no errors. One clean result gives no guarantee about later requests, including after a move to another organization or cloud account. Edits nobody noticed can begin producing 400s, so fix them or set the field.